**After enabling prompt caching on the Claude API, our repeat calls got cheaper, but not by the 90% I had in my head. Is something broken?**

Probably not, for two reasons. First, the discount on repeat requests applies only to the cached portion of the request. Anything outside that portion doesn't get it, so the total bill for a call drops by less than the cached part does. Second, 90% is a rough guide. Cache read prices, meaning what you pay to reuse cached context, differ by model, so no single figure holds for all of them. Use the cache read price of the model you actually call. If your averages include the first request after adding `cache_control: { type: "ephemeral" }` to `client.messages.create` in the TypeScript SDK, remember that it was billed at full cost.